# How the Anthropic Rust SDK finds a credential

The Anthropic Rust SDK (anthropics/anthropic-sdk-rust) is configured through a builder, and the builder's `build` method can locate a credential without one being passed in code. Two environment variables decide whether it goes looking: `ANTHROPIC_API_KEY` and `ANTHROPIC_AUTH_TOKEN`. The fallback search happens only when both are unset. With either one present, `build` does not use the search.

When the search runs, `build` tries three sources in a fixed order and stops at the first credential it finds:

1. **A named profile.** This is the profile whose name is given in `ANTHROPIC_PROFILE`. It outranks the other two sources.
2. **A workload identity.** This credential is configured through environment variables.
3. **The active profile.** Exposed as `credentials::profiles::ConfigDir::active_profile`, it is the last resort and is reached only when the earlier steps produced nothing.

The first step is strict. If `ANTHROPIC_PROFILE` names a profile that cannot be used, `build` returns `ConfigError::Credentials`, so the mistake is reported at construction time.

Steps 1 and 3 both involve profiles, and `build` reads profiles with blocking I/O. The call waits while that read takes place, which is worth remembering when choosing where in a program to call it.

The search is also bypassed when a credential is set on the builder, or when an `authorization`, `api-key` or `x-api-key` header is supplied through `default_header` or `ANTHROPIC_CUSTOM_HEADERS`.